**I'm the deal owner, and our lawyer shared an NDA review with me in Claude Docs. It doesn't cover a situation I'm worried about. How do I ask her about it, and not Claude?**

Use a comment with the **Send to Claude** option unchecked. Select the text in the doc that your question relates to, click **Comment**, uncheck **Send to Claude**, and post the question. It then sits in a thread for the review's author to answer. This works after the author has clicked **Share** and given you edit access to the doc. If she decides the review needs a change, she can reply in the same thread with Send to Claude checked and have Claude make the edit.